Your Anthropic account representative or the Anthropic sales team is the contact in two situations involving HIPAA readiness, a permanent setting on Claude Models on Google Cloud (Anthropic managed). One is an organization that doesn't qualify, for example because it lacks active negotiated pricing with Anthropic. The other is a Console element that hasn't shown up even after allowing for the delay of a day or more that can follow the start of negotiated pricing. That element is the Claude Console's **HIPAA compliance** card.